The `ant` CLI is one of the requirements of the Anthropic Terraform provider (beta), next to Terraform 1.11 or later. Two of its commands matter during setup:

```bash
ant auth login
ant auth status
```

The first signs you in at a terminal and stores the login in a profile, a named configuration file that the provider uses. The output of the second includes your organization ID. An exported `ANTHROPIC_API_KEY` or `ANTHROPIC_AUTH_TOKEN` overrides the saved login.